How many tenants can a Claude Platform organization isolate when it gives each one a workspace for its custom Agent Skills? Without any special arrangement, it can hold up to 1,000 workspaces. A product that outgrows this number and still needs that separation should get in touch with its account team to ask for more. The 1,000 figure is the per-organization workspace limit that applies by default.